Under Inference hooks enforcement, a server's round trip adds to the latency of every governed request in a Claude Enterprise organization, the only kind with this feature. A server that saves the transcript before replying makes the user wait for that write as well. When the purpose is only archiving, the verdict is always `{"action": "allow"}`, so it can go out ahead of storage. Answer-then-persist is therefore the recommended order for an always-allow server.